**Anatomy of the matter-briefing template**

The `matter-briefing` skill, part of the `litigation-legal` plugin in Anthropic's claude-for-legal repository, gives Claude a template for briefing counsel on one litigation matter. It runs from a header, through a body, to a closing decision tree.

**Top block.** A work-product header comes first and varies by role, as set in the plugin config. Below the title are these fields:

| Field | Content |
|---|---|
| Status | Status and stage |
| Risk | Rating, with severity × likelihood |
| Materiality | Category |
| Outside counsel | Firm and lead |
| Last updated | Date |
| Conflicts | Status, flagged if `pending` or `not-run` |

**Body, in order.**

1. One-paragraph summary, which names the pivot fact if one is captured.
2. What's changed recently: the last 3-5 entries from the matter's event log, `history.md`, newest first, with a statement that history is thin when it is.
3. What's next: the immediate deadline, upcoming milestones and decisions pending.
4. Exposure: the range and any change since intake. For a reserved matter, it adds the current reserve and whether recalibration is overdue.
5. Internal owners.
6. Risk re-assessment check.
7. Open questions.
8. "For the conversation."

**Close.** The briefing ends with a next-steps decision tree that follows the `## Outputs` section of the plugin's CLAUDE.md. There are five default branches: draft the X, escalate, get more facts, watch and wait, and something else. The skill treats them as a starting point and tells Claude to customize them to the briefing just produced. The lawyer chooses among the options.